Text already shown to a user may have come from one Claude model while the rest of the same stream comes from another. This happens on the Claude API when a safety classifier refuses midway and the request has opted in to server-side fallback (beta) through `fallbacks`. The client can display output live and flag the handover point. With structured outputs, unfinished JSON can precede the `fallback` block after such a refusal, so the last `text` block is the one to read. The tool runner works without streaming, but a tool runner stream can fail after a fallback.